Linked billing (beta), which lets customers connect a Claude Console organization to a platform's app and pay Anthropic for their usage, works only for Console organizations that Anthropic bills directly. Three groups can't link. The first is customers who get Claude through a cloud provider such as Bedrock, Vertex AI, or Foundry. The second is Claude subscription plans: Pro, Max, Ultra, Team, and Enterprise. The third is Claude Console organizations that pay through the AWS, Google Cloud, or Azure marketplace.